Imagine swapping a workspace-scoped API key for one that has no single-workspace scope in a Ruby service that calls Claude. The new key has to say which workspace each request is for. In the Anthropic Ruby SDK the developer goes through every `create` call and adds the workspace ID, a value beginning with `wrkspc_`, as `workspace_id:`.

```ruby
client.messages.create(
  model: :"claude-opus-5-6",
  max_tokens: 16000,
  messages: [{ role: "user", content: "Draft a release announcement." }],
  workspace_id: "wrkspc_..."
)
```